**Which logging libraries can the Claude TypeScript client write to?**

*Our team is split between consola and signale, and right now the SDK's output just lands in the terminal.*

Either choice is supported. With no logger configured, the Anthropic TypeScript SDK writes to `globalThis.console`. That default prints headers and bodies, though Node.js and Bun shorten nested values, so `messages` shows up as `[Array]`.

Pass your own logger through the `logger` client option. Most logging libraries work, including consola, signale, pino, winston, bunyan and @std/log. With pino it looks like this:

```typescript
import pino from "pino";

const logger = pino({ level: "debug" });

const client = new Anthropic({
  logger: logger.child({ name: "Anthropic" }),
  logLevel: "debug"
});
```

Check what your pick displays, because some loggers, pino among them, print only the message text. If yours doesn't work, open an issue.